SSH sessions in Claude Desktop's Code tab work with remote machines that run Linux, macOS, or Windows. In such a session, Claude Code runs on a remote machine that the user manages, and any of the three operating systems is accepted on that machine. Anthropic stated this when it announced that SSH sessions were generally available.